When a Claude workload meets its quality bar but costs too much, one option is to have the current model think less, make fewer tool calls and do less self-verification. That change usually lowers cost per task and is often quicker, though the loss in accuracy varies with the task and with which model you run. The control for it is the effort parameter, and its default level on the Messages API differs from one model to another.